Vulnerabilities and compliance gaps both come to light, Anthropic's Founder's Playbook says, when a startup's codebase is scanned against the frameworks and standards its target market requires. Which ones apply depends on that market; SOC 2, GDPR and HIPAA are examples. For founders in the Launch stage, the phase after the MVP, this assessment of current status is the opening move in treating security and compliance as a product workstream, and the recommended tool for the scan is Claude Code.